**`Bash(*)` rules and background agent permissions in Claude Code 2.1.20**

`Bash(*)` is an example of a permission rule form that Claude Code 2.1.20 (January 27, 2026) changed to be accepted. Rules like it were treated as equivalent to plain `Bash`. The release made a second permissions change as well: background agents were changed to prompt for tool permissions before launching.